`egress.mode` must appear in every sandbox values file when you upgrade self-hosted Claude Managed Agents on Kubernetes from release 0.14.0 or earlier, because `helm upgrade` requires it. The value that keeps the old default is `publicInternet`. Use it together with two other settings, `egress.clusterCIDRs` and `egress.cmaServer`, as in a Kubernetes deployment of the product.